A meeting bot that goes silent as it joins and accepts the host's unmute requests automatically needs four setup steps in the Zoom Windows Meeting SDK. It fetches the audio controller, stopping if the pointer is null. It registers a `MuteBotAudioListener`, connects to VoIP, and mutes itself:

```cpp
IMeetingAudioController* audioCtrl = meetingService->GetMeetingAudioController();
if (!audioCtrl) return;
audioCtrl->SetEvent(new MuteBotAudioListener(audioCtrl));
audioCtrl->JoinVoip();
audioCtrl->MuteAudio(0, true);
```

These lines run in `SetupMuteBot()`, the setup function of the example that the Zoom plugin in anthropics/knowledge-work-plugins calls "Mute Bot".